**We're on the Claude Enterprise plan. Do we get a say in where our traffic is routed?**

Our admin thinks picking a location is something only API developers can do. Is that true?

**Answer:** It isn't limited to developers. Enterprise Plan users on usage-based billing can select their traffic routing location, so check whether your plan is billed that way. Absent an instruction or other agreement, the default lets Anthropic route traffic to select countries in the US, Europe, Asia and Australia. Keep in mind that the selection concerns routing: Anthropic notes that data is stored in the US, and that it may also be processed for internal processes (safety-related review, product support or incident response, for example) in countries where Anthropic or its affiliates operate.